A restaurant reservation bot has a dozen tools written over time by different people. While replacing forced tool calls for Claude Opus 5.6, the developer considers looping over the list and flagging all of them strict in one line.

Strict tool use should be applied selectively. On Claude Opus 5.6, `strict: true` belongs only on custom tools whose `input_schema` fits the JSON Schema limitations. One of those limits is that every object must set `additionalProperties: false`, so a booking tool with a nested party-details object needs it on the inner object as well as the outer one.

Strict tools bring two more tasks. Nonstandard schema keywords should be removed. The bot also has to handle output that fails the schema: such a response can have the stop reason `schema_enforcement_failed` (Amazon Bedrock returns an error instead), and it should be discarded and retried a limited number of times.